"Dynamic filtering" names a step that sits between a web search and Claude's context window. In the Claude API's web search and web fetch tools, Claude writes code and executes it to filter the search results, so the unfiltered set does not enter the context. The benefits are improved accuracy and better token efficiency. The feature is for Claude 4.6 and later models, a group that includes Fable and Mythos, and it comes with tool versions `web_search_20260209`, `web_fetch_20260209` and later.